**I'm new to shell scripting. How do I get a separate cache file for each session in my Bash status line for Claude Code?**

It takes three lines. Claude Code sends your status line script its session data as JSON on standard input, so you capture that text, pull out the session ID, and place it in a path:

```bash
#!/bin/bash
input=$(cat)
SESSION_ID=$(echo "$input" | jq -r '.session_id')
CACHE_FILE="/tmp/statusline-git-cache-$SESSION_ID"
```

The line `input=$(cat)` stores everything from stdin in a variable. The next one uses `jq -r` to extract the `session_id` field. The last one appends that ID to a name under `/tmp`. Because `session_id` is stable within a session and unique to it, every run in the same session reaches the same file, and other sessions use their own.